The server certificate in the `/create-docker-mcp-tunnel` setup, stored at `data/tls.crt`, is valid for 90 days. Renewing it means re-signing with the same CA (certificate authority) and replacing that file; the CA registered in the Claude Console does not change. mcp-proxy, Anthropic's MCP tunnel proxy, polls for the certificate and reloads it, so no restart is needed.